The crew-rostering group at a regional airline tried out signed agent tokens on Docker Compose and is now repeating the work on its Kubernetes cluster. The notes from the trial talk about editing `docker-compose.yml`, which the cluster doesn't use.

On Kubernetes, self-hosted Claude Managed Agents takes the agent identity key, the private key that signs tokens naming each agent, from a secret. This command creates it in the `cma-server` namespace:

```bash
kubectl -n cma-server create secret generic cma-agent-identity --from-file=agent-identity/signing-key.pem
```

Next, the server chart's values file has to name that secret: `server.agentIdentity.secretName` is set to `cma-agent-identity`.

The last step differs from the trial too. `docker compose up -d` belongs to the Compose stack. On Kubernetes the group follows the procedure called "Apply a change to the settings file", which is also the one to use after a change to the settings or key files alone.